**Reviewing a pull request that pulls the version number out of `group.display_name` to decide which Claude rate limit group a model belongs to. Approve?**

Request changes. An entry from the Rate Limits API can cover models that its label never mentions, so parsing the label misses them. Here is part of an example organization entry:

```json
{
  "group": {
    "type": "model_group",
    "id": "rlg_01Hq7YkP3mZ9dTwRx4cVbN2s",
    "display_name": "Claude Opus 5.5"
  },
  "models": ["claude-opus-5-5", "claude-opus-5-6"]
}
```

Claude Opus 5.6 (`claude-opus-5-6`) sits in the group labeled "Claude Opus 5.5" and shares its limits, though "5.6" appears nowhere in the label. `display_name` is for display only and might change. Have the code search `models`, which lists every model ID and alias that counts against the group, or pass the `model` query parameter to `/v1/organizations/rate_limits`.